**Runbook: preparing a CI job that runs the `ant` CLI**

This runbook covers a build job that uses Anthropic's `ant` CLI with Claude Models on Google Cloud (Anthropic managed).

**Step 1: provide Application Default Credentials (ADC).** For this offering the CLI has exactly one token source, ADC. It accepts no token provider, no credentials object and no setting to skip authentication.

**Step 2: clear competing credentials.** The job must have no API key, no authentication token, no configuration profile named by `--profile` or `ANTHROPIC_PROFILE`, and none of Anthropic's five federation variables. Any one of them can be picked over the Google Cloud settings. The CLI can also stop with an error, for example when only part of the federation set is present or the named profile doesn't exist.

**Step 3: set the workspace the Google Cloud way.** `ANTHROPIC_WORKSPACE_ID` and `--workspace-id` still produce an `anthropic-workspace-id` header, which requests to this offering must not carry. Use `ANTHROPIC_GOOGLE_CLOUD_WORKSPACE_ID` or `--google-cloud-workspace-id`.

```bash
unset ANTHROPIC_API_KEY ANTHROPIC_AUTH_TOKEN ANTHROPIC_PROFILE
unset ANTHROPIC_FEDERATION_RULE_ID ANTHROPIC_ORGANIZATION_ID \
  ANTHROPIC_SERVICE_ACCOUNT_ID ANTHROPIC_IDENTITY_TOKEN \
  ANTHROPIC_IDENTITY_TOKEN_FILE
unset ANTHROPIC_WORKSPACE_ID

export ANTHROPIC_GOOGLE_CLOUD_PROJECT=my-project-id
export ANTHROPIC_GOOGLE_CLOUD_WORKSPACE_ID=my-workspace-id
```

Replace the two placeholder IDs with your own, and remove `--profile` and `--workspace-id` from the job's `ant` commands.

**Step 4: drop base URL overrides meant for the Claude API.** The CLI doesn't send these requests to `--base-url` or `ANTHROPIC_BASE_URL`. The Google Cloud equivalent is `--google-cloud-base-url`.

**Step 5: read the job log.** When more than one credential is set, `ant` prints a note that names the one it uses. Such a note means step 2 missed something.